# The `anthropic_beta_spend_limit` Resource

The Anthropic Terraform provider, installed from the source address `anthropics/anthropic`, manages an Anthropic organization as code. It is public beta pre-release software. One of its resources, `anthropic_beta_spend_limit`, represents a configured spend limit, meaning a cap on metered spend for one scope and one period. The scope is what the limit applies to, and the period is the window over which it resets.

Two arguments are required: `amount` and `scope`. Two more, `betas` and `period`, are optional.

The `amount` argument is a String, not a number. It holds a non-negative integer written in decimal and counted in the minor unit of the organization's billing currency. For USD the minor unit is the cent, so "50000" means $500.00. The read-only `currency` attribute reports the ISO 4217 code of the billing currency, and that currency is the unit in which `amount` is read.

Time enters through `period`, which sets the length of the window that the limit resets over. The `amount` caps spend within each such window. The available values are "daily", "monthly" and "weekly", although not every organization can use every one of them.

Several read-only attributes describe the limit once it exists. The `id` is its unique tagged ID, in the form `spl_...`. The `created_at` and `updated_at` attributes are RFC 3339 datetimes recording when the limit was created and when it was last modified. The Boolean `is_enabled` is `false` when extra usage is switched off for the organization, a case that concerns an `organization` limit. The `amount` is kept while extra usage is off and applies again when it is switched back on. For every other kind of limit, `is_enabled` is always `true`.